**Telling resumed runs from ones still waiting**

After adjusting the spend cap on a Claude Managed Agents (beta) session, an application needs to know which workflow runs are moving again. Those that the cap itself paused restart automatically. Those paused by `user.interrupt` keep waiting until the budget has been changed or removed and a `user.message` then asks the agent to continue its runs. The event stream separates the groups: the update gives only the budget-paused runs a `workflow_run.status_running` event.